An application collects several resumption tokens from turns that paused during the day and plans to continue them all together overnight in bulk. On Claude Models on Google Cloud (Google managed), that plan fails if the bulk mechanism is a batch job. Continuing a turn with Resumable Messages (beta, header `resumption-2026-10-08`) means sending its token, even one still inside its 24-hour lifetime, and that is precisely what a request in a Google Cloud batch prediction job cannot do. The resuming requests need to be sent outside such a job.